A developer who builds Model Context Protocol (MCP) servers at a logistics company wants to know who currently runs the group that looks after MCP's governance documents and community values, and whether that person holds the job indefinitely.

The group is the MCP Governance Working Group, and its charter answers both questions. The Leadership table names Sarah Novotny (GitHub `@sarahnovotny`) as Lead (Interim), with her organization given as Independent (contract Anthropic). The appointment is time-limited: she serves an interim term of no more than one year, counted from the charter approval date recorded in the charter's Changelog. To work out the latest end date, the developer looks up that approval date and adds one year.

The charter also names the group's sponsor, David Soria Parra (GitHub `@dsp-ant`).